Dev wrote a release skill listing its tools in `allowed-tools` frontmatter. After his company tightened its Claude Code policy, the field stopped counting.

The cause is the managed setting `allowManagedPermissionRulesOnly`, which limits developers' own permission rules. With it set, Claude Code v2.1.282 or later ignores `allowed-tools` in skills and `.claude/commands/` files from:

- a repository's `.claude/` directory
- `~/.claude/skills/` and `~/.claude/commands/`, including skills synced from claude.ai
- an `--add-dir` directory
- plugins declared with a `.claude-plugin` manifest inside `~/.claude/skills/` or the project's `.claude/skills/`

From v2.1.284, it also ignores the field in plugins installed from a marketplace or synced from claude.ai, apart from exempt sources. Certain `@inline` plugins in Claude Desktop sessions lose it too, from v2.1.305. Moving his skill between these places won't bring the field back.